Someone who wants to create, deploy and manage Render cloud infrastructure by describing the work in natural language can have an AI app or agent do it through an MCP server, which supplies the tools that the app calls. Render provides an official one, and it appears in the Claude marketplace as the Render connector. Selecting "Add to Claude" on that listing is how it is added.